**From model comparison to a shipped app: notes on reaching Claude from different clients**

A developer with existing OpenAI SDK code wants to see how Claude handles a plant identification task. OpenAI SDK compatibility is a layer that allows the Claude API to be called with the OpenAI SDK. Its intended purpose is testing and comparing models, which matches this early stage.

If the product is written in Swift, another integration applies. Apple Foundation Models is a Swift package that makes Claude available as a language model within Apple's Foundation Models framework.

The Anthropic SDKs bring their own helpers for a backend service. SDK middleware runs custom code on both sides of an exchange, before a request is sent and after the response is received. The tool runner takes over the tool-use loop by executing the developer's tools on Claude's call and returning what they produce. Typed structured output helpers derive a JSON schema from a type in the code, then parse the reply into that type.

Those typed helpers relate to structured outputs, the platform feature that makes Claude's response follow a supplied JSON schema. The counterpart for tool inputs is strict tool use, which holds them to the tool's JSON Schema.

For the task itself, the backend relies on vision, Claude's ability to read and analyze images sent to it. To show text as it is produced, the backend uses message streaming, which sends the Messages API response as server-sent events. The handler should expect that a stream can finish with `stop_reason` `"refusal"`, the signal that streaming classifiers halted it for a possible policy violation.